Extended thinking on the Claude API gained a field named `display` on March 16, 2026. Its purpose was faster streaming: it let a developer leave the thinking content out of responses. The setting that did this was:

```
thinking.display: "omitted"
```

Billing was unchanged by it. Omitting the thinking text sped up streaming but did not alter what a request cost.